**`get_web_identity_token` in a Python token provider**

The `boto3` method `get_web_identity_token` calls AWS STS for an AWS-signed OIDC token. For Workload Identity Federation with the Claude API, it is wrapped in a token provider, a function that returns the token string for the Anthropic Python SDK. The call passes the audience as a list, `RS256` as the signing algorithm, and a duration of 300 seconds. The token is the response's `WebIdentityToken` value.

```python
import boto3

def get_sts_web_identity_token() -> str:
    sts = boto3.client("sts", region_name="us-east-1")
    resp = sts.get_web_identity_token(
        Audience=["https://api.anthropic.com"],
        SigningAlgorithm="RS256",
        DurationSeconds=300,
    )
    return resp["WebIdentityToken"]
```